**Base44: an app-building platform in the Claude Marketplace**

Base44 is an app-building platform powered by Claude and listed in the Claude Marketplace. Its purpose is to let teams in organizations build, ship and run their own internal apps. An internal app is a tool made for a company's own staff, and the listing states the platform's premise in one line: "Teams in organizations can build, ship, and run their own internal apps, no developer required."

The listing identifies the users as sales, HR, finance, operations and other teams in big organizations. These teams, it says, create and ship custom internal tools on their own, and the work covers four parts of an application:

- the frontend, which is the interface people see and use
- the backend, which is the logic running behind that interface
- the database, where the app's records are stored
- the integrations, which connect the app to other systems

All four are described as included, so the listing's claim extends beyond screens and forms to the whole tool.

Claude's role is also stated in the listing. It says that Claude powers the reasoning inside every Base44 app. The stated result is that a team can work with its own processes, data and internal knowledge without handing the work off to a developer. A finance or operations group, on this account, builds around what it already knows about its own work, and the tool is created and shipped by that same group.